**A filter for one tool that also catches notebook edits**

Hannah, a research scientist, set up a script for Claude Code's file edits with the filter `Edit.*`. It keeps running when Claude changes notebooks as well, and she can't see why.

That filter is a hook `matcher`, the field that decides when a Claude Code hook fires. Because `Edit.*` contains a dot and an asterisk, it is a regular expression, tested with JavaScript's `RegExp.prototype.test`. That method succeeds on a match anywhere in the value, so `Edit.*` matches `NotebookEdit` along with `Edit`. Wrapping the pattern in `^` and `$` forces a whole-string match:

```json
{
  "hooks": {
    "PostToolUse": [
      {
        "matcher": "^Edit$",
        "hooks": [
          { "type": "command", "command": "/path/to/after-edit.sh" }
        ]
      }
    ]
  }
}
```

For a separate notebook script, `^Notebook` matches any tool whose name starts with `Notebook`. Similarly, `mcp__memory__.*` matches every tool from the `memory` MCP server.